**Just want to try paging the Compliance API Activity Feed by hand, two records at a time. What are the calls?**

Start with the newest activities, then hand the first response's `last_id` back unchanged as `after_id` to get older ones:

```bash
curl --fail-with-body -sS \
  "https://api.anthropic.com/v1/compliance/activities?limit=2" \
  -H "x-api-key: $ANTHROPIC_COMPLIANCE_ACCESS_KEY" \
  -H "anthropic-version: 2026-10-21"

curl --fail-with-body -sS -G \
  "https://api.anthropic.com/v1/compliance/activities" \
  -H "x-api-key: $ANTHROPIC_COMPLIANCE_ACCESS_KEY" \
  -H "anthropic-version: 2026-10-21" \
  --data-urlencode "limit=2" \
  --data-urlencode "after_id=$LAST_ID"
```

Set `LAST_ID` to the `last_id` value from the first response before running the second call. To step back to the previous page, send a response's `first_id` as `before_id`. A single request may include `after_id` or `before_id`, but never both.